Two teammates on a school bus routing app each built an assistant during a hackathon, and the wiki page where they noted the IDs is out of date. Before starting a new run, the developer needs to see which assistants exist. On Claude Managed Agents (beta), each of them is an agent, the saved definition holding a model and tools that a session refers to by ID. A plain GET on the agents endpoint lists them:

```bash
curl https://api.anthropic.com/v1/agents \
  -H "Content-Type: application/json" \
  -H "x-api-key: $ANTHROPIC_API_KEY" \
  -H "anthropic-version: 2026-10-21" \
  -H "anthropic-beta: managed-agents-2026-04-01"
```

These are the common Managed Agents headers, `anthropic-beta: managed-agents-2026-04-01` among them. The method matters here: `POST /v1/agents` creates an agent, while `GET /v1/agents` lists agents, and listing sessions is a separate request to `/v1/sessions`.